# How to work across several directories in Claude Code

Suppose you start Claude Code in one project folder, and the change you need also touches the sibling folders `../apps` and `../lib`.

**1. Grant access for this run.** Pass the extra working directories to `--add-dir`:

```bash
claude --add-dir ../apps ../lib
```

Claude can now read and edit files in both folders. Claude Code validates that each path exists as a directory. Most network paths, such as `\\server\share`, can't be added.

**2. Supply instructions separately.** The flag grants file access, and Claude Code doesn't discover most `.claude/` configuration from the added directories. If the work needs extra rules, append them to the end of the default system prompt, either inline or from a file:

```bash
claude --append-system-prompt "Always use TypeScript" --add-dir ../apps ../lib
claude --append-system-prompt-file ./extra-rules.txt --add-dir ../apps ../lib
```

**3. Make the directories permanent if you always need them.** Listing them under `permissions.additionalDirectories` in settings keeps them across sessions, so the flag doesn't have to be typed each time.

**4. Know what changes in bare mode.** The `--bare` flag is a minimal mode that helps scripted calls start faster. It skips auto-discovery of your hooks and of skills, custom commands, subagents, MCP servers, auto memory and CLAUDE.md. One exception involves added directories: skills in a directory passed with `--add-dir` still load.

```bash
claude --bare -p "query" --add-dir ../lib
```

In that run Claude has the Bash, file read and file edit tools, and the flag sets `CLAUDE_CODE_SIMPLE`.